Halfway through a long lesson plan, a teacher refreshes the browser. The curriculum tool reconnects to its Claude Managed Agents session with `event_deltas=["agent.message"]`, but the screen stays blank until the whole plan lands at once.

This is expected. Live previews have no replay on reconnect, and a connection opened after a model request began gets no deltas for that in-flight event. The buffered `agent.message` still holds the full text. It may have been emitted during the gap, so every reconnect should use the consolidation pattern: open the stream, fetch history, and dedupe by event ID. In Python:

```python
stream = client.beta.sessions.events.stream(
    session_id=session_id, event_deltas=["agent.message"])
history = client.beta.sessions.events.list(session_id=session_id)
seen = set()
for ev in history:
    if not ev.processed_at:
        continue  # still queued
    seen.add(ev.id)
```

Render that history first, then skip buffered stream events whose `id` is in `seen`.